Connectors and plugins are the two ways to give Claude Tag an MCP server. The first is to add the server as a connector. The second uses a Claude Code plugin: put the `.mcp.json` in the plugin next to its `.claude-plugin/plugin.json` manifest, attach the plugin, and then add the credential the server needs.

```text
.claude-plugin/plugin.json
.mcp.json
```

These routes are needed because Claude Tag doesn't load an `.mcp.json` from a repository it has been granted.